Twenty-one days is how long an invite to a Claude Console organization lasts when it is sent through the Admin API; one created on 2026-08-26, for instance, expires on 2026-09-16. To withdraw a pending invite before then, call `client.beta.organization.invites.delete()` in the Anthropic Python SDK (1.1.0 or later). To see where all of the organization's invites stand, including address, role, status and the date sent, iterate over `invites.list()`:

```python
for inv in client.beta.organization.invites.list(limit=100):
    print(inv.email, inv.role, inv.status, inv.invited_at)
```